`issue-poller.yml`, `agent-builder.yml` and `deploy-preview.yml` are GitHub Actions workflows in `.github/workflows/` of Anthropic's archived Long-Horizon Coding Agent Demo. The first polls for approved issues, the second invokes AWS Bedrock AgentCore, and the third deploys the built app to CloudFront.

```
├── .github/workflows/
│   ├── issue-poller.yml            # Polls for approved issues
│   ├── agent-builder.yml           # Invokes AgentCore
│   └── deploy-preview.yml          # Deploys built app to CloudFront
```